Asked to estimate the work of moving a car-rental chatbot's billing exporter off the older reporting endpoints, a backend developer wonders whether she needs new keys and a new HTTP client.

She needs neither. Going from the legacy Usage and Cost API (`/v1/organizations/usage_report/messages`, `/v1/organizations/cost_report`) to the Usage and Cost Analytics API preserves her credential and `anthropic-version` header. The names `starting_at` and `ending_at` survive, as do the `[]` suffix on array parameters, the pagination field names, the token and cost field names, and the usage bucket widths `1m`, `1h`, and `1d`.

The new API is in beta, so each request gains a header that the legacy API didn't have:

```bash
curl --globoff "https://api.anthropic.com/v1/organizations/analytics/usage?\
starting_at=2026-09-01T00:00:00Z&\
ending_at=2026-09-08T00:00:00Z&\
group_by[]=model" \
  -H "anthropic-version: 2026-10-21" \
  -H "anthropic-beta: analytics-usage-cost-2026-08-24" \
  -H "x-api-key: $ANTHROPIC_API_KEY"
```

Her estimate still needs time for other changes, such as the response shape.